# Reading the Seats page in Claude for Government

Claude for Government divides an organization's seats into seat tiers, and each user who holds a seat holds it on a particular tier. The **Seats** page in the organization admin area summarizes that arrangement. It is written for organization owners who want to know how many seats of each tier the organization has and how many are in use.

Each tier on the page carries two figures:

- **Assigned** is the number of the organization's users who are on that tier. Only active users count toward it.
- **Limit** is the number of seats the organization has been allocated for that tier.

The **Limit** is a hard ceiling. An organization cannot place more users on a tier than that figure allows. If a tier shows an **Assigned** value of 40 and a **Limit** of 40, a forty-first user cannot be assigned to it. If it shows 32 and 40, eight seats remain. Self-managed tiers are the exception to the ceiling: such a tier has no **Limit** unless one has been set for it.

An owner can read these numbers on the Seats page but cannot change anything there, because the page is read-only. Moving a user onto a different tier happens on the **Users** page. Creating a self-managed tier, or editing an existing one, happens on the **Tiers** page. An owner might therefore open Seats to confirm that a tier has room, then switch to Users to move someone onto it.